# Troubleshooting: Claude Code stops, asks or reports something unexpected

**Claude Code refuses to start and mentions a credential.**
Cause: managed settings require a sign-in through `forceLoginMethod` or `forceLoginOrgUUID`, while an API key, a token or `apiKeyHelper` is configured. That combination is refused at startup.
Fix: read the message. Claude Code 2.1.284 (September 28, 2026) improved it to name the credential in use, say where it is set, and explain how to remove it.

**`claude remote-control` asks about trust, or exits.**
Cause: the folder has not been trusted yet. In 2.1.284 the command was improved to ask for workspace trust on the terminal instead of exiting.
Fix: answer the trust prompt in the terminal. If the command exits in an untrusted folder without asking, check the installed version with `claude --version`.

**`claude plugin marketplace add` says that it replaced a marketplace.**
Cause: a marketplace with the same name had already been added from a different source. Version 2.1.284 made the command report this replacement.
Fix: when the replacement was not intended, follow the undo instructions in the command's message.

**Claude Code is no longer watching an artifact.**
Cause: Claude Code 2.1.283 (September 25, 2026) changed artifact watching so that a watch armed automatically ends after 3.5 hours with no activity. The change applied to automatic watches, not to a watch you asked for.
Fix: publish the artifact again or watch it again. Either action re-arms the watch.